Among Claude Fable 5.2, Claude Opus 5.6 and Claude Haiku 5.5, the October 2026 reliable knowledge cutoff belongs to Claude Opus 5.6, and the other two stop at June 2026. The one whose effort parameter defaults to `high` on the Claude API is Claude Fable 5.2, whereas Opus 5.6 and Haiku 5.5 default to `medium`. Adaptive thinking (the model choosing how much to think) is always on for Fable 5.2 and Opus 5.6, and only Haiku 5.5 lacks the always-on marking.